# Questions and Answers: What Claude Can Deliver for a Brand

**How does Claude produce visual materials?**
It combines reading images, processing design references and writing code. With those abilities Claude generates business cards, flyers and other marketing materials that match a user's branding guidelines and are ready to print or edit.

**What do print-ready files from Claude look like?**
In Claude Academy's "Create brand assets" example, made for a coffee shop called Morning Ritual, the business card arrives as a 3.5" × 2" PDF with crop marks (cutting guides) and 1/8" bleeds (artwork extending beyond the trim edge). The flyer is an 18" × 24" PDF in CMYK, the color model used in printing, at 300 DPI. A high-resolution QR code PNG completes the set.

**Can the QR code be styled?**
Yes. Claude can generate a custom-styled QR code that links to a website. Morning Ritual asks for rounded corners in place of blocky squares for a more organic appearance, and receives the code both on the business card and as a standalone PNG file.

**Is Claude limited to print?**
No. Claude can digitize existing print materials and develop new digital content for an online presence. A follow-up message can ask for an HTML page that matches the print aesthetic, repeating features such as watercolor circles, a paper grain effect and layered typography, with sections for a logo, a menu with prices, and location and hours.

**Does Claude help with publishing that page?**
It can walk the user through deploying the HTML page on Netlify or GitHub Pages.